The Express middleware sample for Zoom Apps, in the partner-built Zoom plugin of Anthropic's knowledge-work-plugins repository, checks incoming requests for Zoom's encrypted `X-Zoom-App-Context` header. When the header is present, the plugin's `decryptContext` function decrypts it using the client secret from the environment, and the result is saved as `req.zoomContext`. The middleware calls `next()` whether or not the header was there.

```javascript
app.use((req, res, next) => {
  const contextHeader = req.headers['x-zoom-app-context'];
  if (contextHeader) {
    req.zoomContext = decryptContext(contextHeader, process.env.ZOOM_APP_CLIENT_SECRET);
  }
  next();
});
```